Docker will run an MCP tunnel image without looking at who signed it, and Helm and Argo CD skip the signature check too. An engineer upgrading a Claude Enterprise tunnel stack therefore can't treat a successful deployment as proof of origin. Ahead of any install or upgrade, the chart and both images, `tunnel-client` and the proxy image `tunnel-gateway`, need their signatures and provenance confirmed as a separate step. The tool for it is cosign, version 3 or later, and the signer is Anthropic's release workflow.